**When I budget review hours for a diligence-grid run, do I only need to count the cells the agent flagged as uncertain?**

That would undercount. According to the `diligence-grid` README in anthropics/claude-for-legal, reviewer time scales with `unclear` + `needs_review` + `answered` cells, not only the flagged ones. The reason is that the template's materiality filter and column classifications apply heuristics, not legal judgment. A cell marked "answered" is still wrong if the extractor worker misread the clause, so those cells need checking too. The same caution covers materiality: a contract that the schema calls immaterial may be the one that kills the deal.